**Q: Is the Triggers & Events Working Group still in charge of MCP Events? I also can't work out which repo has the spec.**

That name is out of date. According to SEP-3415 (created 2026-10-05), the Triggers & Events Working Group is now the Tasks and Events Working Group, and it owns the Model Context Protocol Events extension. Two GitHub repositories under `modelcontextprotocol` are involved, with different roles. Incubation happens in `experimental-ext-triggers-events`. The specification itself is published in the official extension repository, `ext-events`, under the path `specification/beta/events/`, so that is the one to open when you want the spec text.